Should you replace the token when a Claude Enterprise MCP tunnel client reports that a service is unavailable? No, because a fresh token changes nothing for this kind of error. The tunnel client retries, and your part is to wait for it. You can recognize the situation in the tunnel client's log by either of two messages, `HTTP 503 Service Unavailable` or `authentication service unavailable`.